Which long secret string goes into the installer? A developer at a boat-parts distributor has several and guesses wrong more than once while connecting a parts catalog through an MCP tunnel in Claude Enterprise. Setup requires a valid setup token that belongs to that exact tunnel, and each mistake leaves a recognizable error:

- **401:** The setup token is no longer valid, or a connect token or Developer API key took its place. First rule out a forward proxy that removes the `anthropic-beta` header.
- **403 with `Permission denied`:** Another API key was stored, or the plan or compliance configuration rules out tunnels.
- **404 with `Tunnel not found`:** If the tunnel ID matches the tunnel's page, the token belongs to another tunnel.
- **`it has no credential`**

For each of these, the developer runs setup with a new token.